**The `limit` parameter of List Message Batches**

`limit` is an optional numeric query parameter of the Claude API's List Message Batches endpoint (`GET /v1/messages/batches`, in the beta reference). It controls how many items one page of results holds. When a request leaves it out, the page size is `20`. The smallest accepted value is `1` and the largest is `1000`.

```bash
curl "https://api.anthropic.com/v1/messages/batches?limit=100" \
    -H 'anthropic-version: 2026-10-21' \
    -H "Authorization: Bearer $ANTHROPIC_API_KEY"
```